`web_search` and `web_fetch`, the web tools in self-hosted Claude Managed Agents, are off by default in releases after 0.14.0. Turn on web tools when you upgrade if your agents use either one. If you don't, the result depends on the agent. One that names either tool and leaves that tool on can't start sessions. Other agents lose the tools, and no error appears.